A travel-planning prototype that Henrik wrote hung for an hour because the coordinating agent waited on a reply that never came. It had also been sending notes to a helper that had already exited.

Both problems are handled by the messaging tools in the Claude Cookbook notebook "Multi-agent teams under latency pressure and budgets" (Python, Messages API, default model `claude-fable-5-1`). The `wait_for_message` tool blocks on the agent's event for at most 90 seconds:

```python
try:
    await asyncio.wait_for(hub.event[name].wait(), timeout=90)
    out = "new messages below"
except TimeoutError:
    out = "no messages yet (waited 90s)"
```

The `send_message` tool takes `recipient_ids` and `content`. Its result lists who received the message ("delivered to ...", or "no one") and adds "not running" for the rest. Only agents whose status is "active" or "waiting" receive mail, so the sender learns when a recipient has finished.